**I've got an in-house inventory lookup I'd like my Claude agent to call. It's already wrapped in an MCP server on our network. Where does it plug in if I self-host the sandbox?**

It can plug in at the worker. With self-hosted sandboxes in Claude Managed Agents (beta), the worker, which is the process on your infrastructure that runs tool calls, is able to serve custom tools that you supply. Those tools may come from an MCP server inside your own network, so your inventory lookup fits: wrap the MCP server as custom tools and let the worker serve them.

Doing it this way lets you skip an MCP tunnel, the separate feature that controls how Anthropic reaches MCP servers in your network. A tunnel remains an option too, since self-hosted sessions can use tunneled or public MCP servers.